`Cross-matter context` is a setting that the policy-redraft skill, part of the regulatory-legal plugin in anthropics/claude-for-legal, consults when matter workspaces are in use. A matter workspace is a per-matter folder holding files such as `matter.md`. The skill tells Claude never to read another matter's files unless `Cross-matter context` is `on`, so without that setting Claude is to stay out of other matters' folders.